# Reference: four errors when the /resume list won't load

In a Claude Desktop SSH remote session, `/resume` lists the Claude Code sessions saved on the remote host. When the list fails to load, the wording of the message points to a different place each time.

### `Your organization's settings don't allow resuming sessions from this host or folder.`

Policy is blocking the request. An administrator verifies three things:

* `sshHostAllowlist`, the device's list of permitted SSH hosts, allows this host.
* `allowedWorkspaceFolders`, the setting that restricts workspace folders, allows this folder.
* The kind of credential in use works on a remote host.

### `Can't list this host's sessions.`

The host doesn't hold the session to Amazon Bedrock. Begin with the host's managed settings and see whether they lack both `"parentSettingsBehavior": "merge"` and an `allowedProviders` list. If that isn't the cause, the log is the next place to look.

### `Sessions on this host can't be listed.`

Either the device or the host doesn't qualify for resuming. A host that runs Windows is one example. The log covers the remaining causes. This message resembles the previous one, so compare the exact words before acting.

### `Couldn't load sessions from the host.`

The connection is down, or the host's answer was unusable. Ask the user to select **Try again**. A message that comes back calls for two checks by the administrator: read the log, and, where a launcher is in use, confirm that it answers correctly and in time.